**Q: Which keywords need a row in an MCP traceability file? Just the MUSTs?**

More than the MUSTs. SEP-2484, the MCP proposal created 2026-03-27, treats the traceability file (`sep-NNNN.yaml`) as complete when every MUST, MUST NOT, SHOULD and SHOULD NOT in the SEP's Specification section has a row. The RFC 2119 equivalents SHALL, REQUIRED and RECOMMENDED count too. Each row is either a conformance check or a documented exclusion. MAY requirements are the exception and need no rows. The levels also differ in how results appear: a check for a SHOULD-level requirement, such as "SHOULD include `qux` when available", reports as a warning rather than a failure.